# How to take the Claude Cookbook content policy pipeline to production

These steps apply to the Python pipeline in the Claude Cookbook guide "Content policy enforcement with Claude." In it, Claude compiles policy text into a ruleset of JSON rules and extracts typed fields from each submission, and a rule engine with no model calls returns the verdict. The guide's own policies and data are synthetic and are not compliance guidance.

1. **Treat rulesets as immutable.** Publish a policy change as a new ruleset version and never edit an existing version in place.

2. **Write a record for every review.** Store six items: the content, the extracted fields, the ruleset version, the context, the verdict and the trace (the engine's account of which conditions held). With that record you can answer an auditor who asks "why?" months later. You can also replay past reviews against a proposed ruleset before you adopt it.

3. **Prepare extraction for volume.** Place the extraction schema in a cached prefix of the prompt, and use the Batch API when you backfill existing content.

4. **Give `needs_review` a human queue.** Route those verdicts to people and monitor their rate. If nulls climb on a particular field, its description usually needs work.

5. **Show which rules lean on the model.** Any rule with `uses_llm_fields` set rests on model judgment, and the people reading verdicts should be able to see that.

6. **Keep the `uncompilable` list in view.** It holds the policy clauses that could not become rules, because they need systems outside this pipeline. Carry the list forward into each new ruleset version:

```python
active_v2 = {
    "derived_fields": {**active["derived_fields"], **addition["derived_fields"]},
    "rules": active["rules"] + addition["rules"],
    "uncompilable": active.get("uncompilable", []),
}
```

Here `active` is the current ruleset and `addition` holds the newly compiled rules.